**I want my Claude Code mod to slip Claude some extra info with each prompt without cluttering the user's message. Do I have to append it to `e.text`?**

No. Changing `text` shows up in the transcript and prompt history. For text that only Claude reads, have your `prompt.submit` hook add to `context` by returning `next({ ...e, context: [...(e.context ?? []), extraText] })`:

```javascript
on('prompt.submit', async ($, e, next) => {
  const extraText = 'This project uses npm test to run its tests.'
  return next({ ...e, context: [...(e.context ?? []), extraText] })
})
```

The user's message looks the same in the transcript, and Claude also reads the added line. Spreading `e.context ?? []` first keeps any context that an earlier hook added, and it falls back to an empty array when there is none.